`access_token` is a field in the code exchange response even when a customer approved only `org:billing_attribution`, the deprecated OAuth scope of Claude Platform Linked billing (beta). Its presence is misleading in that case. The value is not a customer's own access token, and your app must not use it as one. A customer with that approval has no token of their own, so the app bills their Claude organization by authenticating as its operator service account instead.